Attaching a resource to a session in Managed Agents (beta) takes a different verb than making most other objects. A developer used to `client.beta.sessions.create` in Python or TypeScript, or `client.Beta.Sessions.New` in Go, might expect the same word under session resources. The correct word there is `add`: write `client.beta.sessions.resources.add` in Python and TypeScript, and `client.Beta.Sessions.Resources.Add` in Go.